Ahead of festival season, a ticketing startup brings up a second cluster serving the same seat-map tool. The developer starts drafting a request for new entries in claude.ai and plans to reuse last month's test result.

For another install of an existing Claude Enterprise MCP tunnel, both plans need changing. Skip any MCP server that already has a custom connector. The new install does need its own evidence: a member repeats the tool call until this install's `mcp-proxy` log shows `request completed` with status `200` or `202`.

```bash
kubectl -n mcp-tunnel logs -l app.kubernetes.io/component=gateway \
  -c mcp-proxy --prefix --tail=-1 --since=2m | grep "request completed"
```

Run it within 2 minutes of each call. With several clusters or hosts, read every log and keep calling until each shows a new line. The exception is a procedure that names the install to test.